**Claude Platform on AWS versus bedrock-runtime for thinking budgets**

*Beginner here. I can use either Claude Platform on AWS or Amazon Bedrock (bedrock-runtime). Does one let more Claude models reason with a token budget?*

Neither has an edge. The feature you mean is extended thinking, where a Messages API request sets `thinking` to `{"type": "enabled"}` with `budget_tokens`. On Claude Platform on AWS it is available with Claude Opus 4.5 and Claude Haiku 4.5 and deprecated with Claude Opus 4.6 and Claude Sonnet 4.6, exactly as on bedrock-runtime. The other Amazon Bedrock variant is narrower and lists only Claude Haiku 4.5. Since you're starting fresh, note that extended thinking is legacy: use adaptive thinking unless your model rejects it.